**Q: `domain_limit_exceeded` on POST /domains in Claude Tag. Is that a rate limit I should back off from?**

Backing off won't help, since this is a capacity limit. In the Claude Tag API (beta, Claude Enterprise organizations only), `domain_limit_exceeded` arrives with status `400` and means the Bundle already holds 500 domain entries, the allow and block rules that it applies to requests. You can add entries until the Bundle reaches 500, and a request to add another is refused. The count isn't limited to what your code created: entries that people added count toward the 500 too. `GET /domains` returns the Bundle's entries as a paginated list, so you can see what is taking up the room.